**Two conditions before revoking the CA behind a supplied MCP tunnel certificate**

The old certificate authority (CA) of a Claude Enterprise MCP tunnel with a supplied server certificate stays active until two things are true, in order. All installs must be serving the certificate from the new CA, and a tool call made through the tunnel after that point must pass. Then an Owner or Primary Owner picks out the CA by the fingerprint you recorded at the beginning and revokes it in the tunnel's **Certificates** list, which finishes "Replace the CA of your server certificate".